Someone writing a system prompt from scratch in Anthropic's agent-sdk-workshop can find working patterns close at hand. Each pre-configured breakout exercise in the repository has a config with a finished prompt and a chosen set of tools, and the prompts in particular are good material to study. Borrowing patterns from those configs is recommended for participants building their own agent in the Freeform breakout, which starts with nothing selected.